Beatriz, a front-end designer, dislikes every stock color scheme in Claude Code. She has built her own and saved it, and her team also ships a branded one inside a plugin. What she needs is the way to select either.

Besides built-in values such as `"dark"` and `"light"`, Claude Code's `theme` setting accepts two custom forms, `"custom:<slug>"` and `"custom:<plugin-name>:<slug>"`. They select a custom theme from `~/.claude/themes/` or from a plugin, with the slug identifying the theme.

If her own theme in `~/.claude/themes/` has the slug `sunset`, she writes this in any settings file:

```json
{
  "theme": "custom:sunset"
}
```

For a theme with the slug `brand` in a plugin named `studio-kit`, the value includes the plugin's name: `"custom:studio-kit:brand"`.